Starting a personalised space from a template, setting custom properties and filtering existing Spaces can each be done from a Claude conversation, with no need to switch to another tool. The spaces in question are Valuecase's digital sales rooms and onboarding spaces. This capability is described in the Claude marketplace listing for the Valuecase App, which attributes it to Valuecase MCP, the link between Claude and the user's Valuecase workspace.